At a regional retailer, network administrator Dana can call the company's gateway from her work laptop without trouble, yet registering it for Claude ends in "The check didn't pass". Her laptop is on the corporate VPN.

That detail points to the first cause to rule out. The connection check in the **Connect a gateway** dialog of Claude Tag's **Federated agent access** needs Claude to reach the address from the internet over HTTPS. Before touching any token settings, Dana should confirm three things:

1. The host name resolves publicly.
2. The TLS certificate is valid.
3. The gateway doesn't sit behind a VPN.

If the gateway answers only over the VPN, the third item fails. Once it is publicly reachable, she can run the check again and move on to the later causes if the message returns.